Open-ended problem-solving, dynamic decision-making, and complex multistep processes whose path forward isn't predetermined are kinds of work that, in Anthropic's view, current automation could never deliver as ways of scaling operations. AI agents have the potential to let companies across industries scale in these three ways, Anthropic says. The claim comes from its claude.com guide titled "Building Effective AI Agents: Architecture Patterns and Implementation Frameworks".